Perspectives is a resource collection on claude.com, found at claude.com/resources/perspectives. It gathers ideas and points of view on where AI is headed, from builders and leaders who are thinking through what comes next. Entries include articles such as "Uber's CISO on building an insider threat program for AI" (Oct 13, 2026) and "Deploying AI from pilot to production" (Sep 14, 2026), a guide written with Accenture.